**Tool results go back with `"role": "user"`. Doesn't that make each one a new user message, and so a new task budget?**

The role doesn't decide it; the content does. Under task budgets (Claude API beta, header `task-budgets-2026-03-13`), the budget covers one agentic turn, and a user message containing `tool_result` blocks continues that turn, because your client is resolving tool calls that belong to it. Adding text alongside doesn't change this:

```json
{
  "role": "user",
  "content": [
    { "type": "tool_result", "tool_use_id": "toolu_01", "content": "<npm audit output>" },
    { "type": "text", "text": "Also check the Dockerfile." }
  ]
}
```

That message still draws on the current budget. Only a user message with no tool results starts a new turn with a fresh budget, and today earlier turns' history still counts while it stays in context.